No High or Critical vulnerability may remain unremediated when certain constrained products in the Anthropic Cyber Defender Program, or material changes to them, reach general availability. Those products are Offensive Constrained Offerings (Red Team Access or Specialized Access) and Defensive Constrained Offerings (Defense Access) that have a data retention exemption. A qualified independent third party, or an internal red team independent of the builders, tests them against an Anthropic-supplied scope that includes trying to gain unconstrained model access. Anthropic must have the executive summary, in-scope findings and remediation evidence ahead of general availability. This is the program's penetration testing requirement.